**What is `http://127.0.0.1:6276/oauth/callback`?**

When you test an OAuth-protected Model Context Protocol (MCP) server and the login returns to `http://127.0.0.1:6276/oauth/callback`, you are seeing the default redirect URI of the MCP Inspector. This is the address to put in a client metadata document's `redirect_uris` or to register for a pre-registered client. A different address is possible, provided it is still a loopback address. The Inspector flag that sets it is `--callback-url`.